An engineer studying how agent skills order their tool calls asks whether a math lesson's background lookups have to run one after another.

In Anthropic's `k12-lesson-differentiation` skill they don't. Once the math standard resolves in the Learning Commons Knowledge Graph, four calls depend only on the standard's `caseIdentifierUUID`, the identifier extracted from it. The skill tells Claude to issue those four as one parallel batch, each with its full parameters:

```
find_standards_progression_from_standard(caseIdentifierUUID, direction="backward")
find_standards_progression_from_standard(caseIdentifierUUID, direction="forward")
find_misconceptions_for_standard(caseIdentifierUUID, subject="Mathematics")
find_learning_components_from_standard(caseIdentifierUUID)
```

The Illustrative Mathematics lesson-materials lookup, Step 5 of the sequence, stays out of the batch. It runs on its own terms, with its own lookup modes and its own teacher confirmation.